Greg Meyers, EVP and Chief Digital and Technology Officer of Bristol Myers Squibb, is quoted in Anthropic's customer case study on the company: "Most enterprise AI stops at the chatbot. The real prize is the untapped value still trapped behind decades of data silos… Anthropic's Claude gives us the agentic capabilities, pace of innovation, and security necessary to connect our systems."